Hookify's `/hookify` command file, part of Anthropic's claude-plugins-official repository, gives two example patterns for rules on the `file` event, which matches the Edit, Write and MultiEdit tools in Claude Code. One targets code patterns:

```
console\.log\(|eval\(|innerHTML\s*=
```

The other targets file paths:

```
\.env$|\.git/|node_modules/
```

The first finds `console.log(` calls, `eval(` calls and `innerHTML` assignments, while the second finds paths that end in `.env` or contain `.git/` or `node_modules/`.